Enterprise Search, Anthropic's plugin for searching a company's connected tools in one query, is installed with two commands run in order. The first adds the `anthropics/knowledge-work-plugins` marketplace. The second installs the plugin from it, identified as `enterprise-search@knowledge-work-plugins`, which pairs the plugin's name with the marketplace's name.

```bash
claude plugin marketplace add anthropics/knowledge-work-plugins
claude plugin install enterprise-search@knowledge-work-plugins
```